**Q: Could someone just paste a working curl command? I want our Claude Enterprise plugin marketplace's default installation setting to be "available".**

Call the Update Plugin Marketplace endpoint of the Plugins API:

```bash
curl https://api.anthropic.com/v1/organizations/plugin_marketplaces/$MARKETPLACE_ID \
    -H 'Content-Type: application/json' \
    -H 'anthropic-version: 2026-10-21' \
    -H "Authorization: Bearer $ANTHROPIC_API_KEY" \
    -d '{
          "default_installation_preference": "available"
        }'
```

Set `MARKETPLACE_ID` to the ID (prefixed `marketplace_`) of a marketplace your organization owns, and `ANTHROPIC_API_KEY` to an Admin API key with the `write:plugins` scope. Plugins without their own setting, including ones added later, take this default. Be aware that a default can be changed afterward but not removed. Organizations with HIPAA readiness enabled can't use the Plugins API.